The flag management skills of GrowthBook Skills, a plugin in the Claude marketplace, handle several stages of a feature flag's life, according to the listing. They create flags with collision-safe key validation and toggle environments on or off. They also configure targeting rules and progressive rollouts with metric guardrails, and they manage draft revisions and approvals.